Claude Code 1.0.0 is the release in which Anthropic's agentic coding tool for the terminal became generally available. Its changelog entry has two items: general availability and the introduction of two models, Sonnet 4 and Opus 4. The entry directly before it in the changelog is 0.2.125, so 1.0.0 marks the move from the 0.2 series to the 1.0 series.